**Forgot to send my key to the Access Transparency transparency log and got a 404 instead of a 401. Bug?**

That response is expected. On the transparency log endpoints (beta), `404` covers several situations:

- The request carried no key.
- The key is neither a Compliance Access Key nor a Console Admin API key.
- The key is valid, but there is no log it can read, or the position you requested is not available.

"No log to read" is intentionally opaque. An organization outside your key's scope, an organization that doesn't exist, and one whose log hasn't been created yet all look identical. A log is created when the first Access Transparency event is recorded after enablement, so a newly enabled organization sees `404` until then.